CreateMemory and UpdateMemory, the two operations that write memory text in Claude Managed Agents (beta), pick their target differently. A memory is a text document inside a persistent memory store. CreateMemory is told where the new document goes by a `path`. UpdateMemory is told which existing document to change by its ID, which starts with `mem_` and appears in the URL.

```
POST /v1/memory_stores/{memory_store_id}/memories               # CreateMemory, at a path
POST /v1/memory_stores/{memory_store_id}/memories/{memory_id}   # UpdateMemory, by ID
```